Claire has joined a project where Claude Code runs hooks, and she wants to see which ones are configured. She also needs to edit one that lives in the project's settings, and she would rather do it from VS Code than hunt through files.

Claude Code 2.1.269 added a Hooks dialog to the command menu of the VS Code extension. The dialog is for viewing hooks and for adding, editing, or removing them in three places: user, project, and local settings. Claire opens the command menu, chooses the Hooks dialog, and edits the project hook there.

Three kinds of hooks stay read-only in the dialog: managed hooks, plugin hooks, and session hooks. If the hook she wanted to change had come from a plugin, the dialog would not let her edit or remove it.